Deciding Whether the Zoho Invoice Plugin Fits Your Billing Work

Zoho Invoice appears as a plugin in the Claude marketplace on claude.com, with an "Add to Claude" button on its page. Three questions help decide whether it suits a given job. Every capability below is the listing's own claim.

First, check whether the records you work with are covered. The Zoho Invoice MCP connector, by its listing's account, can create, retrieve, update and manage customers, estimates, expenses, invoices and payments. A task such as looking up a customer's invoice, updating an estimate or creating an expense falls inside that list of records and actions.

Second, consider how you want to give instructions. The listing says the Zoho Invoice MCP Server is meant for AI assistants to manage invoices, payments and billing data using natural language, so it suits someone who would rather describe a billing task in plain words to an assistant.

Third, ask whether the work involves automation. The connector can automate invoicing and related financial operations, according to the listing, provided it has the required permissions. Anyone counting on automation should confirm that those permissions are in place, because the claim depends on them.

Once the plugin is added, its tools can be recognised by name. A tool is a named operation that a connector exposes, and this connector exposes four: ZohoMCP_listTools, ZohoMCP_getSchema, ZohoMCP_getFeatures and ZohoMCP_executeTool.